**If I merge a duplicate project now and import again next month, will Claude Desktop ask me the merge question all over again?**

Usually not. After a merge in Claude Desktop on third-party (3P), later imports from the same source go into the existing project as well. Two exceptions apply. For an import from a folder you added, Claude Desktop asks again. For a Claude Desktop export, which is an export file from another device, it also asks again unless you click **Import as my own** each time. Be aware of one limit: once the projects are merged, later imports don't bring files for the duplicate.